Mei teaches a coding class and has six tool connections set up in Claude Desktop. She wants the same ones in her terminal, and she worries that one broken entry will ruin the whole transfer.

The command she needs is Claude Code's `claude mcp add-from-claude-desktop`, which imports the MCP servers she selects from Claude Desktop. If it can't add one of them, it keeps going, imports the rest, and prints a line for each failure with the reason after the server name:

```text
Could not import my server: Invalid name my server. Names can only contain letters, numbers, hyphens, and underscores.
```

Mei can then deal with only the servers that were listed. This holds from v2.1.205 onward. On earlier versions of Claude Code, the first server that failed stopped the import.